Sofia maintains an open-source charting library. She likes the idea of Claude Code acting on new pull requests, but pull requests keep changing: a reviewer leaves a remark, or the automated tests fail an hour later. She wants to know whether Claude sees only the first version.

In a Claude Code GitHub routine, it sees the later activity too. A GitHub routine is an automation subscribed to GitHub repository events, part of the routines research preview Anthropic introduced on April 14, 2026. Claude opens one session per PR and continues to feed updates from that PR into the same session. Because those updates reach the session, Claude can address follow-ups such as comments and CI failures. If three of Sofia's pull requests match the routine's filters, there are three sessions, and each receives the updates from its own PR.